Mei-Ling writes internal tooling for a university research lab. One thread in the lab's Claude Managed Agents session has served its purpose, and she wants her cleanup script to put it away. Her first draft reused the GET method from her other thread calls, and she is checking whether that is right.

It isn't. In the Claude API's beta sessions API, the operation she needs is Archive Session Thread, and it uses POST. Its path is the address of the thread with `/archive` added at the end:

```
POST /v1/sessions/{session_id}/threads/{thread_id}/archive
```

Her script fills in the session's ID for `{session_id}` and the thread's ID for `{thread_id}`. The listing, fetching, event-listing and streaming endpoints for session threads are all GET requests, so archiving is the one thread call where Mei-Ling has to switch the method.